At least one company (Gesellschaft) in an account is the condition for letting Claude work on the formation, bookkeeping and tax data of a German GmbH or UG through this marketplace connector. The account in question is one with Legistry, the service behind the connector, and an account without any company does not meet the requirement stated in its listing.